Lucia manages a small product team and is comparing ways to help her engineers judge risky changes and keep past decisions at hand. She wants to confirm that a candidate does more than look up code.

The Graphify plugin for Claude has 24 tools, and nine of them have names that point to her interests:

```
graphify_impact
impact_and_risk
graphify_tests_for
recall
remember
memories_about
list_repositories
list_workspaces
set_workspace
```

They sit alongside what the plugin's Claude Marketplace listing describes: investigating the likely impact of a change, locating related tests, and using repository memory to recall saved decisions and constraints or save a note. Lucia should weigh the stated conditions too. Impact and test results don't guarantee complete coverage, memory features depend on the workspace plan, and selecting a workspace can change the account default.